**Receiving an agent's message in fragments**

To show an agent's reply as it is written, a client of the Claude API's Managed Agents beta can receive pieces of the message before the finished event arrives. These pieces are `content_delta` fragments, delivered on a best-effort basis over the thread's stream at `GET /v1/sessions/{session_id}/threads/{thread_id}/stream`. The Stream Session Thread Events endpoint sends them to a connection whose `event_deltas[]` query parameter includes the value `agent.message`.